`ca_certificate_pem` is the body parameter of the Claude Admin API's deprecated, beta Create Tunnel Certificate endpoint (`POST /v1/organizations/tunnels/{tunnel_id}/certificates`) for MCP tunnels. It is a string holding a PEM-encoded X.509 CA certificate, with a maximum length of 8192 characters. The value must contain exactly one certificate and no private-key material. The body below uses a placeholder, not a real certificate.

```json
{
  "ca_certificate_pem": "---BEGIN CERTIFICATE---\n...illustrative placeholder, not a real certificate...\n---END CERTIFICATE---\n"
}
```